A backend developer on a grocery-delivery app can call Claude without trouble but can't get into the Claude Console to look up a workspace ID. The company uses Claude Models on Google Cloud (Anthropic managed), the Anthropic-operated Claude API with Google Cloud IAM access control, and he holds `roles/claude.user`.

The predefined roles are `roles/claude.admin`, `roles/claude.user` and `roles/claude.viewer`, and only `roles/claude.admin` can open the Claude Console. The Console is reached from the Google Cloud console. A developer without Console access must ask someone who has it for the workspace ID, which is listed under Settings > Workspaces and starts with `wrkspc_`. He also shouldn't plan on scripting administration broadly, because most of the Admin API is not offered on this platform. For tasks that can be done either in the Console or through the API or the `ant` CLI, the API or `ant` is the route to use.